# Worked example: two Claude Code plugins change during one session

Priya starts an interactive Claude Code session with two enabled plugins. One is a copied plugin, running from a cached copy on disk, that supplies a hook, an MCP server, and a monitor. The other has a `command` source, meaning Claude Code runs a command and installs the directory it prints.

**Shortly after startup.** Claude Code re-runs the second plugin's command in the background, as it does once per session for every enabled command-sourced plugin. Its marketplace has auto-update off, which makes no difference, and `DISABLE_AUTOUPDATER` would not have prevented the run either. Had Priya set `CLAUDE_CODE_DISABLE_NONESSENTIAL_TRAFFIC`, this run would have been skipped. So would the other background run, which happens at startup or on `/reload-plugins` when an enabled plugin's installed version is missing from the cache. Installing or updating the plugin herself runs the command regardless.

**The output differs.** The underlying tool has changed, so the hash of the command's output is new and Claude Code installs a new version. It would ordinarily reload that version in the running session. Here the reload would invalidate the session's prompt cache, so Priya keeps the old version until she types:

```text
/reload-plugins --force
```

**Later, the copied plugin updates.** Its hook command, MCP server, and monitor all continue on the previous version's path, as an LSP server would. Priya runs `/reload-plugins`, and the hook and MCP server move to the new path. The monitor does not; she restarts the session to switch it.